A billing account in Claude for Government is the place where an agency's credits and seats live. Anthropic sets up billing accounts together with the agency, and an agency can have one or more of them. Organizations, the groups of users who share seats and policies, are funded from these accounts, with each organization linked to exactly one.